`approve(event)` is left for the developer to write when streaming a Claude Managed Agents session with the Anthropic Java SDK's beta API. It yields the allow-or-deny decision for a paused tool call, either by asking a person or by applying a rule the developer chooses. In an unattended run it should deny. Its result feeds a helper, here `confirm`, that sends the confirmation; `ask` is an `Optional` of `BetaManagedAgentsAgentEvaluatedPermission.ASK`.

```java
var call = event.asAgentToolUse();
// you write approve(): ask a person or apply your own rule; deny when unattended
if (call.evaluatedPermission().equals(ask)) confirm.accept(call.id(), approve(event));
```